**Q: How does Anthropic group the use cases for Claude Science?**

Anthropic's Claude Science product guide arranges its function and workflow use cases along the research lifecycle in three stages. "Discover and plan" comes first, followed by "Analyze" and then "Polish and publish." A fourth category, adjacent document and regulatory work, sits beside those three. That category is assigned to other Claude surfaces, namely Cowork and Microsoft 365, and covers the point where work crosses into document and submission territory. The three lifecycle stages therefore describe what Claude Science itself covers, while the fourth category describes what the neighboring surfaces pick up after results leave the lab.